**`budget_tokens` size errors**

The size of `budget_tokens`, the fixed budget for extended thinking on the Claude API, can trigger three errors. All are 400 `invalid_request_error` responses.

| Budget | Condition | Fix |
|---|---|---|
| Under 1,024 | Below the minimum | Set 1,024 or more |
| Equal to or above `max_tokens` | Interleaving not in effect | Raise `max_tokens` or lower the budget |
| Above the model's context window | Interleaved thinking beta sent | Lower it to the window size or less |

The beta is `interleaved-thinking-2025-05-14`, which allows thinking after tool results.